# Code review: a Claude Code mod whose `settings.read` hook denies too much

**Under review:** `first-mod`, a Claude Code mod (a module of hooks that Claude Code loads). The author reports that its settings values are ignored.

**Comment 1: the refusal comes from this mod.** The attached debug log has a line of this form:

```text
settings.read: refused to the engine (engine: $.settings.read: <reason>); the settings' own values stand
```

Claude Code prints a hook's reason there when a `settings.read` hook refuses with `{ deny: reason }`. I searched the mod's code for the text in the parentheses and found it in your `settings.read` hook. That match identifies your hook as the one refusing.

**Comment 2: check who is reading.** The hook returns `{ deny: reason }` without looking at the caller, so Claude Code's own request for settings gets refused. Please check `next.origin`, and return `{ value }` when it shows that Claude Code is reading settings.

**Comment 3: send diagnostics to the log.** The hook has this call:

```javascript
$.ui.log('first-mod: settings.read ran')
```

With one argument, `$.ui.log` adds a dim line to the transcript. A diagnostic like this one belongs in the debug log, which takes a second argument:

```javascript
$.ui.log('first-mod: settings.read ran', { to: 'debug' })
```

**Comment 4: verify before merging.** Start a session with `claude --debug-file ./mod-debug.log --plugin-dir ./first-mod`, then follow the mod's lines live in another terminal:

```bash
tail -f ./mod-debug.log | grep first-mod
```

Afterwards, search the whole file for `refused to the engine` and confirm that the new session didn't log it.